**Q: I'm new to Claude Managed Agents and my agent will run overnight with nobody watching. Do I have to keep a stream open or keep asking the API what happened, or can it notify me somehow?**

It can notify you through webhooks. Claude Managed Agents offers webhooks for lifecycle events on seven kinds of resource: sessions, vaults, agents, deployments, deployment runs, environments and memory stores. They are documented at `/managed-agents/webhooks`. Webhooks are an alternative to polling or streaming for unattended deployments. A scheduled deployment starts a session each time its cron schedule fires and tracks that firing as a deployment run, and both the session and the run are covered by webhook lifecycle events.